**Subbly Ecommerce Toolkit: an overview**

Subbly Ecommerce Toolkit is a plugin listed in the Claude marketplace. Its purpose is to connect an AI assistant to Subbly, the ecommerce platform. The plugin itself describes Subbly as a subscription commerce platform, and it names three things the platform is for: subscription boxes, memberships and one-time products.

The listing gives the plugin two kinds of work. One is store management, which covers the products, bundles, subscriptions, customers, orders, coupons and webhooks in a Subbly store. The other is development, namely building custom storefronts with the Subbly SDK and the cart widget.

Under the heading "What's included", the listing shows six named parts, referred to here as components:

1. `subbly`
2. `subbly-cart-and-checkout`
3. `subbly-catalog`
4. `subbly-coupons`
5. `subbly-customers-and-orders`
6. `subbly-store-insights`

Five of the six names point to a particular area of the store. The first, `subbly`, carries only the platform's name, and it has a general role: its description opens with "Start here for any Subbly task." That description also states when the component applies. It is to be used when the user mentions Subbly, or mentions their Subbly store or shop. A request about a membership, a subscription box or a one-time product sold through Subbly therefore has the same starting point, the `subbly` component, whichever area of the store it concerns.